**Why an empty result can mislead a business owner**

A small business owner who reads "no open work orders" in a morning brief tends to accept it, even when the real cause is that the connector feeding the brief could not retrieve any data. Output of that kind is wrong and confident at once. Anthropic's Small Business plugin calls this failure mode "silent failure" in the gotchas list of its build-connector skill, and it identifies the specific mistake as handing back an empty result after a failed fetch.